Marta manages research operations and has set up her colleagues' Rally accounts. A new analyst wants to connect an AI assistant to Rally, and Marta asks what that assistant would be able to look at.

The Claude marketplace listing for the Rally MCP plugin (rally-mcp) answers this directly: "All access respects your existing Rally permissions—your assistant sees only what your account is authorized to view." According to the listing, then, the analyst's own Rally account sets the boundary. Whether the analyst is searching the participant pool, opening recorded transcripts or reading survey responses through Rally's MCP server, the assistant works within the permissions that account already has. Marta can treat the analyst's existing Rally permissions as the measure of what the assistant can see.